While logging responses from Claude Fable 5.1, the developer of a spreadsheet assistant notices a `signature` on every `thinking` block. She wonders what it covers, since that decides which parts of her requests she can safely change later.

Claude Fable 5.1 is one of the models with preserved thinking, and on those models the `signature` records two things. The first is the model that produced the block. The second is the conversation that produced it, which has three parts: the top-level `system` prompt, the set of `tools`, and every message before the block.

For her assistant, this means the formula-lookup tools, the instructions in `system` and all earlier user and assistant messages are tied to the reasoning. When she resends the block, the Claude API requires those parts to match, so she adds new content at the end and leaves them alone.